**One patent framework, two directions**

Checking an accused product against a patent calls for the same tools as checking one's own product for freedom to operate: claim charts, the all-elements rule and a flag for the doctrine of equivalents. Only the product under examination changes. The ip-legal plugin in Anthropic's claude-for-legal repository therefore keeps the detailed framework in `/ip-legal:fto-triage`, and the patent mode of `/ip-legal:infringement-triage` points there, calling itself that skill's mirror image.